Users of Claude Models on Google Cloud (Anthropic managed) find no Claude Console field for choosing where a workspace stores data at rest, because all workspaces there use `"us"`. Claude Platform on AWS offers no such choice either, and Claude Managed Agents sessions on it run with `"us"` as the effective value. The setting that both platforms leave non-configurable is workspace geo, which is independent of inference geo, the control for where model inference runs.